**Billing an employee's request to their company: which profile goes in the call**

To charge a request to a customer's Claude organization, name the profile linked to that organization, even when the person making the request has a profile of their own. The individual's profile stays usable for requests that your own organization pays for. In the Python SDK, the parameter that carries this choice is `user_profile_id`. Linked billing on the Claude API is in beta, and sending `billing_policy` requires the `user-profiles-billing-2026-10-01` header:

```python
message = client.beta.messages.create(
    model="claude-opus-5-6",
    max_tokens=1024,
    messages=[{"role": "user", "content": "Hello, Claude"}],
    betas=["user-profiles-billing-2026-10-01"],
    user_profile_id="uprof_01HV9Z",  # the customer's linked profile
    billing_policy={"type": "billing_policy", "bill_to": "user_profile"},
)
```